**Decision guide: when a morning-plant-pulse run meets a problem**

The `morning-plant-pulse` skill in the Claude for Manufacturing plugin builds a plant's morning production report unattended and puts no question to anyone, since there is nobody present at 4am. Its instructions to Claude settle the following cases in advance.

**Did the compute engine work?** The join and report steps normally run in bundled code, so that each run computes its numbers identically:

```
python3 -I <this skill's folder>/scripts/pulse_compute.py --exports <export folder> \
  --out pulse-output [--day YYYY-MM-DD] [--profile <profile_path>] [--rates <rates_path>]
```

If there is no code execution, or the script exits non-zero, Claude follows the `data-consolidate` and `daily-production-report` skills as written, states which happened, and never mixes the two routes.

**Did every export land?** If one did not, the run continues. The day record is marked `data_complete: false`, and the gap appears at the top of the page and in the trend. A zero must never stand in for it.

**Did the engine print `safety:` lines?** If so, they open the reply and the page verbatim, minus the prefix, on every run and even after a failed check. If only a CMMS (maintenance system) connector shows a machine as seized, down or under repair, Claude adds a matching line. If none were printed, Claude names every machine whose records say so and writes: "Follow your plant's lockout procedure before anyone works on a machine. This is not a safety assessment, and a machine this report does not name is not cleared."

**Did the publish return a URL in this run?** Only then may Claude say "updated". When publishing fails, the page goes to `pulse-output/` with the words "the dashboard was not updated." The reply stays near 150 words and names the page, and it carries the full page only when nothing could be written.